One line of text, stating that a tool had returned an image, was all that Claude used to get when a remote Model Context Protocol (MCP) server's tool produced an image in its result. The picture itself stayed out of Claude's view. According to Anthropic's Claude changelog, that was how the MCP connector on the Messages API worked until the beta announced on December 18, 2026, which passes the actual image along instead.